Compatibility with the Claude API and backing from Anthropic are separate things. A service can be designed to work with the Claude API while being a third-party product that Anthropic neither owns, operates nor endorses. A developer considering such a service still has to decide whether to trust it, checking its security practices and terms before any connection. That description fits the example remote MCP servers in Anthropic's documentation, which offer services and tools remotely through the MCP protocol.